**Q: My payroll entry is off by a small amount. Can't Claude just park the difference in a suspense account so I can close it out?**

The payroll-prep skill in Anthropic's small-business plugin tells Claude not to do that. Its Books Sync reference says a payroll journal entry must balance, meaning debits equal credits, and an entry that fails to balance signals that something is wrong in the figures it was built from. Claude's instruction is to say so and stop. Plugging the gap into a suspense account, a holding account for unexplained amounts, would make the totals agree without fixing anything. The reference gives the reason in one line: "A forced balance hides the error permanently."